Grace builds a software product and is considering tying one workspace to a single user profile. Before she commits, she wants to know what that does to her app's requests and whether she can undo it.

The argument is `user_profile_id` on `anthropic_beta_workspace`, in the Anthropic Terraform provider (public beta). It holds the ID of a user profile to attach to the workspace. From then on, every inference request through that workspace must name this profile, and the API rejects a request that names none or a different one.

The choice is permanent. The profile can't be replaced or removed later, and it can't be deleted until every workspace that has it is archived. It also has to agree with the workspace's encryption key: a workspace and its key must have the same user profile, or both have none. Grace makes sure her app's requests name the profile before she applies.